`platform_telemetry_destination_workspace_added` and `platform_telemetry_destination_workspace_removed` are two activity types returned by the Compliance API's `GET /v1/compliance/activities`, and they share a pair of string fields. `telemetry_destination_id` identifies the telemetry destination whose workspace list changed. `workspace_id` is the tagged ID of the workspace that was put on or taken off that list, in a form such as "wrkspc_01HX...".

```json
{
  "type": "platform_telemetry_destination_workspace_added",
  "telemetry_destination_id": "tdst_01HX...",
  "workspace_id": "wrkspc_01HX..."
}
```